**Freshness banner and example rows in Claude for Manufacturing**

The freshness banner and the example row are two elements that the Claude for Manufacturing artifact style tells skills never to omit. The banner, a panel stating each data source, when it last refreshed and the window it covers, must not be skipped on anything built from an export. A count must not be rendered without an example row. Both instructions are in the "What not to do" list of `shared/artifact-style.md`.